**`anthropic_version` in a raw Bedrock invoke body**

`anthropic_version` is a JSON body field in a raw cURL call to Claude at `/model/{model-id}/invoke` on Amazon Bedrock's `bedrock-runtime` endpoint, where it is set to `bedrock-2023-05-31`. It sits beside `max_tokens` and `messages`. The model is chosen by the URL: `{model-id}` is replaced with an inference profile ID (prefix, period, base model ID) such as `global.anthropic.claude-opus-5-6`.

```json
{
  "anthropic_version": "bedrock-2023-05-31",
  "max_tokens": 1024,
  "messages": [{"role": "user", "content": "Hello, world"}]
}
```